To learn which Claude Fable 5.2 thinking blocks vanished after a router, retry or fallback changed the model, errors are no help, because the request goes through normally. Look instead for entries in `input_transformations` carrying `reason: "model_binding_mismatch"`, one for every block dropped in the switch. The listing is a beta capability, and requests obtain it by sending the header `thinking-binding-controls-2026-08-01`.